# Decision guide: where the board-minutes skill branches

Several choices in the board-minutes skill, from the corporate-legal plugin in Anthropic's claude-for-legal repository, depend on the user's setup and answers. Configuration is kept in `~/.claude/plugins/config/claude-for-legal/corporate-legal/CLAUDE.md`.

**Is the prior meeting's date in that file's board calendar?**
- Yes: Claude is to use it in the standard language approving the previous minutes.
- No: the draft leaves the date as [DATE OF PRIOR MEETING].

**Which house format do the seed documents use?** Seed documents are the user's sample minutes. The skill calls the amount of discussion to capture the hardest part of minutes, and it tells Claude to follow the seed format exactly.
- Long-form narrative or action minutes: Claude follows that format.
- Hybrid: the item decides. Acquisitions, financials and significant approvals are major items and get full narrative, while routine items are action-only.

**Is the Role under `## Who's using this` set to Non-lawyer?** Claude reads this before minutes are adopted as final, at the consequential-action gate in Step 4.5. If so, it asks whether an attorney has reviewed the draft, since adopted minutes are the official record of the board's decisions and the primary evidence that actions taken at the meeting were authorized.
- Explicit yes: Claude may proceed.
- No explicit yes: Claude is not to produce the final adoption-ready version, though a marked-DRAFT for attorney review is allowed.

**Does the non-lawyer need to find a lawyer?** The skill directs them to their professional regulator for a referral service.
- US: the state bar
- England & Wales: the SRA or Bar Standards Board
- Scotland, Northern Ireland, Ireland, Canada or Australia: the Law Society
- Anywhere else: the jurisdiction's equivalent